The DataHub Skills plugin, listed in the Claude marketplace, includes four agents alongside its skills and slash commands. They are `comment-resolution-checker`, `connector-researcher`, `connector-validator` and `metadata-searcher`. In that order, they check whether earlier PR review comments were addressed, research source systems for connector development, run provided validation scripts, and carry out DataHub search, browse and lineage operations.